**Code as the interface for general agents**

"Code is all you need" is how Anthropic labeled its approach to agent design in an article on Agent Skills dated January 22, 2026. The idea is that code is less a single use case than an interface through which an agent can carry out almost any digital work.

The view replaced an earlier one. By Anthropic's account, the industry first embraced domain-specific agents, on the assumption that coding, research, finance and marketing each called for their own tools and scaffolding. Improvements in model intelligence and agent capability led Anthropic to build general agents that work through code. The article listed what had changed since late 2024: MCP had become the standard for agent connectivity, Claude Code had launched as a general-purpose coding agent, and Anthropic had released the Claude Agent SDK with a production-ready agent out of the box.

Claude Code illustrates the principle. Anthropic regards it as a general-purpose agent that happens to work through code, as well as a coding agent. Producing a financial report involves research through API calls, storage in the filesystem, analysis in Python and a synthesis of insights, and every one of those steps happens through code. Bash and a filesystem are enough scaffolding.

The same preference shapes how tools are handled in Agent Skills, the folders of instructions, scripts and resources that agents load on demand. A skill can bundle scripts to serve as tools. Anthropic lists three problems with traditional tools: some have poorly written instructions, the model can't always modify or extend them, and they often bloat the context window. Code, in contrast, documents itself, can be modified, and doesn't have to stay in context at all times.